A marketing agency writes ad copy tools for several clients, one workspace each. A freelancer's IAM policy is limited to a single workspace, and the agency plans to add web sign-in, assuming the same limit will carry over.

On Claude Platform on AWS, that assumption fails. The IAM action `aws-external-anthropic:AssumeConsole` opens a Claude Console session, and the session covers the whole organization instead of one workspace. Some Claude Console pages bypass IAM action checks. On those pages, a principal with either Claude Console role, Admin or Developer, can see the entire organization's usage, cost and rate limits, whatever its IAM policies allow.

Assigning the Developer role would not hide those figures. The agency should grant `AssumeConsole` only to principals who may see and act on the whole organization, and keep the freelancer on route-mapped API actions.